Pagination cursors in the Model Context Protocol (MCP) came with spec advice that clients not "persist cursors across sessions." SEP-2567 (created 2026-03-11) removes the session concept from the protocol, and that advice disappears along with it. The proposal puts no replacement rule in its place: cursor stability and snapshot consistency are both declared outside the scope of SEP-2567.